A personal finance app has two chat screens. One researches market news and should search the web, and the other crunches budget numbers and should run code. The developer hunts for a per-session switch for these abilities and finds none.

In Claude for Foundation Models, the beta Swift package for Apple's Foundation Models framework on the OS 27 betas, server tools (web search, web fetch and code execution, run on Anthropic's infrastructure) are set through `serverTools` on `ClaudeLanguageModel`. They are not set on `LanguageModelSession`, because that type belongs to Apple. Different tool sets per conversation therefore need separate model instances:

```swift
let newsModel = ClaudeLanguageModel(
  name: .sonnet5, auth: auth, serverTools: [.webSearch(maxUses: 5)]
)
let budgetModel = ClaudeLanguageModel(
  name: .sonnet5, auth: auth, serverTools: [.codeExecution]
)
```

Each screen then creates its session with the matching instance as the `model:` argument.